Jonas had a calendar reminder to restart his repeating check of a flaky test suite every week, because it always expired after seven days. His administrator, meanwhile, wanted to know how to stop such background work across the company.

Both questions concern recurring tasks in third-party (3P) deployments of Claude Desktop. Version v6.28899.6 (2026-11-20) changed new recurring tasks in a Code session, such as `/loop`, to run for up to 30 days instead of 7. The longer limit is for new tasks, so Jonas gets it on tasks created on that version. On an SSH host, these tasks can keep using the organization's provider with the app closed. For the administrator, setting `scheduledTasksEnabled` to `false` turns off all scheduled tasks, and it takes effect from each session's next start.